An offboarding job at a lumber supplier marks itself failed when this Python SDK call first returns a 400 error:

```python
client = anthropic.Anthropic()

deleted = client.beta.organization.external_storage.delete(
    "estrg_01SDCCSbTxrXDpWc1phhtcfK"
)
```

The call deletes Anthropic's record of an Amazon S3 bucket used for Enterprise Frontier Safeguards (EFS, in beta) on Claude Platform. For a draining bucket, one that a workspace used and none uses now, the Admin API delete takes more than one call. The first returns `external_storage_in_use`. If the record's `status.removal_started` is `true`, the job should resend the delete every few minutes until it succeeds. If it's `false`, the error's message says what to do.

Switching to the Claude Console may not make it one step either. A row still listed a few minutes after **Delete** needs **Finish deleting** from its menu. If the row remains after an hour, the supplier contacts its Anthropic account team.